To tag a Messages API call with an end customer's user profile from the Anthropic SDK, you pass the `uprof_` ID as a parameter, and the SDK turns it into the `anthropic-user-profile-id` header. The `ant` CLI does the same through its `--user-profile-id` flag. C# and Go name the parameter `UserProfileID`, PHP uses `userProfileID`, Java uses `.userProfileId()`, and Python calls it `user_profile_id`:

```python
message = client.messages.create(
    model="claude-opus-5-6",
    max_tokens=1024,
    messages=[{"role": "user", "content": "Draft a welcome email."}],
    user_profile_id=profile_id,
)

print(message)
```